**Managed Agents: where does a cheap-model helper get configured?**

In the `multiagent` roster. On Managed Agents, a subagent (a second agent that handles a sub-task for the main one) is defined as an entry in that roster, and it is the subagent that runs on the cheaper model.

The arrangement exists because of prompt caching. Moving the main loop itself to a cheaper model in the middle of a session would invalidate its cache. With a roster entry, the inexpensive work, for example reformatting a batch of notes, goes to the subagent while the main loop stays on a single model from start to finish and keeps its cached prefix valid.